**`BetaPackagesType` not found in C# v13: removed or renamed?**

Renamed. The Claude C# SDK v13 (API version `2026-10-21`) turned only the required one-value properties into constants. An optional one, for example `BetaManagedAgentsGlobToolConfigParams.Type`, still uses an enum. Among the enums that stayed, two changed their names between v12 and v13:

- `BetaPackagesType` became `Anthropic.Models.Beta.Environments.Type`.
- `BetaManagedAgentsBashToolConfigParamsType` became `Anthropic.Models.Beta.Agents.Type`.

Both new enums are called `Type` and differ by namespace, so check that each reference points to the right one when you update it.